ClaudeForFoundationModels 0.2.0, released on 2026-09-09 from the anthropics/ClaudeForFoundationModels repository, contained a breaking change, meaning a change that is not backward compatible. The change had two parts. The project adopted Xcode 27 beta 5, and it began replaying assistant turns, which are Claude's earlier replies in a conversation, as the API sent them. The same change also appeared among the release's features, where it closed issue #23.